A logistics engineer has written two async functions decorated with `@tool`, one that tracks parcels and one that quotes shipping, and now needs to hand both to an agent. In the Claude Agent SDK for Python, custom tools reach the agent as a bundle: an MCP server built with `create_sdk_mcp_server`.

```python
from claude_agent_sdk import create_sdk_mcp_server, ClaudeAgentOptions

shipping_server = create_sdk_mcp_server(
    name="shipping",
    version="1.0.0",
    tools=[track_parcel, quote_rate],
)

options = ClaudeAgentOptions(
    mcp_servers={"shipping": shipping_server},
)
```

The function takes a `name`, a `version` and the `tools` list containing the decorated functions. The engineer then passes the resulting server to the agent through the `mcp_servers` field of `ClaudeAgentOptions`, a dict that maps a key to each server.